`"thread": {"type": "create"}` restarts a Claude message thread after threshold compaction (beta) has summarized it. The request carries `system`, `tools`, the pausing edit, and the same headers, `message-threads-2026-08-12` and `compact-2026-01-12`. Its first message is an `assistant` message holding only the `compaction` block, with other response blocks and earlier messages omitted.

```json
{
  "model": "claude-opus-5-6",
  "max_tokens": 16000,
  "cache_control": { "type": "ephemeral" },
  "system": "You are a support agent for Acme. Keep replies short.",
  "thread": { "type": "create" },
  "context_management": {
    "edits": [{ "type": "compact_20260112", "pause_after_compaction": true }]
  },
  "messages": [
    {
      "role": "assistant",
      "content": [
        { "type": "compaction", "content": "Summary of the conversation: the user asked about a late order." }
      ]
    }
  ]
}
```